# How web tool settings combine across agents in Claude Managed Agents

Claude Managed Agents (beta, header `managed-agents-2026-04-01`) gives agents two web tools, `web_search` and `web_fetch`. Each tool's entry in the agent toolset can carry `allowed_domains`, the only hosts the tool can reach, or `blocked_domains`, hosts it can never reach. A multiagent session coordinates several agents, so more than one list can apply to a single thread. All of the applicable lists are enforced simultaneously.

An agent that appears in the `predefined_agents` list of `subagents` is called a listed agent here. Three sets of per-tool lists bind it: the lists in its own definition, the lists of any agent that called it, and the current lists of the agent that the session runs.

Allow lists behave as an intersection. A host is reachable only when every applicable `allowed_domains` list covers it. Block lists behave as a union, because `blocked_domains` lists add together. Both rules point the same way: a listed agent can shrink the set of hosts that a web tool reaches, and it has no means of enlarging that set.

Two other settings follow a different rule. `max_content_tokens` caps how much fetched page content `web_fetch` puts into the context, and `user_location` localizes `web_search` results. Neither is merged across agents. A thread takes one value, looking in this order:

1. Its own tool configuration, if the value is set there.
2. The agent that called it.
3. The current configuration of the session's agent.

One kind of entry has nothing to contribute to either rule. A `{"type": "self"}` entry in `predefined_agents` carries no web settings, so it follows whatever `web_search` and `web_fetch` settings the session's agent currently has.